Pulling fields from invoices into a fixed structure is a job where unrequested extras get in the way, and the same goes for any pipeline whose steps should behave predictably or any API use case built on a carefully tuned prompt. Claude Sonnet 5 generally performs better on work of this kind. The trait responsible is its literal instruction following: it interprets the prompt explicitly, which yields precision.